A team on Google Cloud that wants to define a reusable, versioned Claude agent uses the offering called Claude Models on Google Cloud (Anthropic managed). A team on AWS can choose between Claude Platform on AWS and Amazon Bedrock, keeping in mind that Bedrock handles some parts differently. Whichever of the three is used, the status is Beta, and the feature being accessed is agent configurations in Claude Managed Agents.